**The two subskills of the prior-auth-review-skill compared**

Anthropic's prior-auth-review-skill, part of the anthropics/healthcare repository, splits an insurer's review of a prior authorization (PA) request into two subskills. Each has its own markdown instruction file, and the skill tells Claude to read that actual file and follow it instead of executing from memory.

| | Subskill 1: Intake & Assessment | Subskill 2: Decision & Notification |
|---|---|---|
| Instructions | `references/01-intake-assessment.md` | `references/02-decision-notification.md` |
| Output | `waypoints/assessment.json` (consolidated) | `waypoints/decision.json` and `outputs/notification_letter.txt` |
| Duration, by the skill's estimate | 3-4 minutes | 1-2 minutes |

Subskill 1 gathers and judges evidence. It collects the PA request information, validates provider credentials and codes, searches coverage policies, extracts clinical data and assesses medical necessity against policy criteria. Its result is a recommendation of APPROVE, DENY or PEND. The NPI, ICD-10 and CMS Coverage MCP calls in this stage are meant to run in parallel for optimal performance. When it finishes, the user is asked whether to proceed to Subskill 2, and a reply of N saves and exits.

Subskill 2 turns that recommendation into a decision. It loads the assessment, has the recommendation confirmed or overridden, produces decision-specific content, writes a provider notification letter and documents the audit trail. What the content contains depends on the outcome:

- An **approval** carries an authorization number, validity dates and limitations.
- A **denial** states specific reasons, policy references and appeal rights.
- A **pend** sets out documentation requests and a submission deadline.